**The 5-minute default and 1-hour option for Claude's prompt cache**

The default TTL (time to live) for Claude prompt caching is 5 minutes, and it is a minimum lifetime. Each use of the cached content refreshes it, so a prefix that keeps being read stays available. Anthropic also offers a 1-hour TTL for cases where 5 minutes is too short. The cache cannot be cleared manually; a cached prefix expires automatically after a minimum of 5 minutes of inactivity.